A platform lead named Priya keeps a spreadsheet of the engineers she expects to get accounts in her company's Claude Console organization, and she messages each one to ask whether access has arrived. She wants a list of who has actually come across from the company's Identity Provider (IdP).

Her organization uses SCIM directory sync, which provisions and deprovisions users from IdP assignments without requiring them to log in first. That list already exists. In Console she opens the Identity and access settings (platform.claude.com/settings/identity), clicks "Manage SCIM" in the User provisioning section, and views the Directory. Users shown in the Directory will be provisioned to Console. Claude Enterprise administrators do the same from Organization and access. SCIM is offered to Enterprise plans and to Console organizations with their own parent organization or an Enterprise parent, not to Team plans or Console organizations joined to a Team plan's parent.